**Reference card: `document` block shapes for PDFs in the Claude Messages API**

A `document` content block delivers a PDF to Claude. Its `source` object identifies the file, and this card compares two of the three source kinds (the third is a URL).

| | Base64 source | Files API source |
| --- | --- | --- |
| `type` | `"base64"` | `"file"` |
| Remaining fields | `"media_type": "application/pdf"`, `"data"` | `"file_id"` |
| How the PDF arrives | Encoded inside the request | Uploaded earlier, then referenced |
| Suited to | A local PDF or one with no URL | A large PDF, repeated use, or avoiding encoding overhead |

**Getting a `file_id` (Python SDK).** Pass a three-part tuple to `client.files.upload`: the filename, a file object opened in binary mode, and the MIME type. The `id` of the returned object goes into the source.

```python
with open("/path/to/document.pdf", "rb") as f:
    file_upload = client.files.upload(file=("document.pdf", f, "application/pdf"))

block = {
    "type": "document",
    "source": {"type": "file", "file_id": file_upload.id},
}
```

**Adding prompt caching.** To improve performance when the same PDF is queried again and again, add `cache_control` beside `type` and `source`, at the top level of the block:

```python
block = {
    "type": "document",
    "source": {
        "type": "base64",
        "media_type": "application/pdf",
        "data": pdf_data,  # base64 string
    },
    "cache_control": {"type": "ephemeral"},
}
```

**Platform limits.** Amazon Bedrock (including bedrock-runtime) and the Google managed form of Claude Models on Google Cloud accept base64 sources only. On Microsoft Foundry, `file_id` sources need a Hosted on Anthropic deployment.